Aiko's TypeScript agent uses an MCP server that pauses mid-task to ask which project to work in. On unattended runs nobody is there to answer. On attended runs, people sometimes type a project name that no longer exists.

A request for user input from an MCP server is called an elicitation, and the Claude Agent SDK has two hooks (callbacks run on agent events) for it. `Elicitation` fires when an MCP server requests user input mid-task, and it can respond to the request programmatically, which covers the unattended runs. `ElicitationResult` fires when a user responds to an MCP elicitation, and it can modify or block the response before it returns to the server, which lets Aiko correct or stop a bad project name.

Each is registered by name in the `hooks` object of `options`. Both are TypeScript-only.